**Our Claude Enterprise org has several hundred members. Do I need to write a paging loop to get all their spend limits with the Python SDK?**

No. When you iterate over a Spend Limits API list result, the SDK fetches further pages as you go, and the `ant` CLI behaves the same way. The `limit` parameter sets the page size, not the total number of results.

```python
client = anthropic.Anthropic()
count = 0
for effective_limit in client.beta.organization.spend_limits.effective.list(limit=20):
    count += 1
print(count)
```

This loop visits every member's row even though `limit` is 20. If you want only the first few rows, stop iterating yourself with `break`. The client reads the Enterprise Admin API key from `ANTHROPIC_API_KEY`.